**Cache diagnostics on turn two and beyond (Claude API, Java)**

*I wrote one helper that always sends `previousMessageId((String) null)` and I reuse it for every turn. Fine?*

That form is for the first turn only. Once you have a response, the next request should refer to it, so your helper needs the earlier message as an argument:

```java
.diagnostics(DiagnosticsParam.builder()
    .previousMessageId(previous.id())
    .build())
```

Here `previous` is the response from the earlier turn. This is how the Anthropic Java SDK links each request to the response before it. The diagnostics parameter is one half of the setup. The other half is marking the block you want cached with `CacheControlEphemeral`, from `com.anthropic.models.messages`. The feature is non-beta, so these requests go through `client.messages()`.